**We run Claude Code non-interactively and want our own MCP tool to decide on permission prompts. How do I wire that up, and could the first turn start before our server is connected?**

Use `--permission-prompt-tool` with the tool's full name, in the form `mcp__<server>__<tool>`. The tool must be on an MCP (Model Context Protocol) server that the run loads:

```bash
claude -p --mcp-config ./mcp.json --permission-prompt-tool mcp__permissions__approve "query"
```

Here the tool is `approve` on a server named `permissions`. Before running the first turn, Claude Code waits for that server to connect. The wait has a limit, the `MCP_TIMEOUT` startup timeout, which defaults to 30 seconds.